RileyBot integrates with school management systems, which lets it understand each student's age, classes, teachers and learning needs. Claude, the model behind this K-12 learning assistant, uses that information inside RileyBot to give age-appropriate responses and to accommodate learning needs. It also offers helpful instructions that guide students to the answer rather than just giving them the answer.